Some `url_sources` values for the `web_fetch` tool in the Claude Managed Agents beta API consist of nothing but a type. Those values are these two objects:

```json
{"type": "all"}
{"type": "none"}
```

Because neither has any other field, each can be written as a bare string instead: "all" stands for the first object and "none" for the second. That string form, limited to those two words, is named `BetaManagedAgentsWebFetchURLSourceShorthand`.